An editor at a cooking magazine has been copying the house style guide into the agent's opening instructions, where rules and task blur together. She asks her developer to attach it as a labeled reference instead.

For a deployment in the Claude API's beta Managed Agents (`POST /v1/deployments`), the developer adds a `document` block to a `user.message` event in `initial_events`. Its `source` can be `base64` (with `data` and a `media_type` such as "application/pdf"), `text` (with `data` and a `media_type` that must be "text/plain"), `url`, or `file` (with `file_id`). Two optional fields help: `title` names the document, and `context` gives the model additional context about it.

```json
{
  "type": "document",
  "source": {
    "type": "text",
    "media_type": "text/plain",
    "data": "Give oven temperatures in Celsius."
  },
  "title": "House style guide",
  "context": "Applies to all recipe drafts."
}
```